An administrator's policy or a machine's managed settings can call for Claude Code to sign in through a Cloud gateway. The policy case appears as `Administrator policy requires a Cloud gateway sign-in on this machine`. The managed settings case appears as `Managed settings on this machine configure a Cloud gateway sign-in; run interactive /login to authenticate.` A missing gateway sign-in is reported as `Not signed in to the Cloud gateway — run /login.`